A new hire zipped the wrong folder and uploaded it for a check. The result said the collection wasn't valid, and she spent a while hunting for a broken plugin that did not exist.

In the report from Validate Plugin Marketplace Archive (Plugins API, Claude Enterprise organizations only), the field to read first is `manifest_error`. It is set when nothing could be validated: the archive or repository could not be read, or `marketplace.json`, the file that declares the plugins, is missing, malformed or over a limit. In every other case it is null.

Its companion `manifest_error_code` is a stable identifier for that error and is null whenever `manifest_error` is null. One such code looks like this:

```json
"manifest_error_code": "marketplace_sync_manifest_not_found"
```

Scripts should branch on the code and show `manifest_error` to the person.